**How to read the Omni Analytics tool list by its verbs**

Omni Analytics, a plugin in the Claude marketplace, lets users ask business questions, explore what their team has already built, create new dashboards and custom apps, and set up schedules and routines. It lists 24 tools, and each name starts with a lowercase verb. Sorting by that verb makes the list easier to learn.

**Step 1: Take the two large groups.** Six names start with "list", among them `listBranches`. Five start with "get", including `getData`, `getApp` and `getAppDraft`.

**Step 2: Take the pairs.** "Run" opens `runQuery` and `runSavedQuery`. "Pick" opens `pickModel` and `pickTopic`. With the two large groups, these account for 15 tools.

**Step 3: Learn the download trio.** Three verbs that are each used once share an ending: `startDashboardDownload`, `checkDashboardDownload` and `fetchDashboardDownload`. The count is now 18.

**Step 4: Add the remaining app and draft tools.** Besides `getApp` and `getAppDraft`, which were counted in step 1, the plugin has `patchApp`, `putApp` and `publishDraft`. All three start with "p", and they bring the count to 21.

**Step 5: Finish with the last three.** `askOmni` is the first tool listed and the only one that carries Omni's name. With `searchContent` and `queryUsageAnalytics`, the total reaches 24.